**Q: My handler does `phases[event.workflow_run_phase_id].name` on every phase event. The ID is always one the run declared up front, so that's safe, isn't it?**

It needs a fallback. In Claude Managed Agents (beta), a phase event of a workflow run (the execution of a multi-agent program the agent wrote) names its phase by `workflow_run_phase_id`:

```json
{
  "type": "workflow_run.phase_started",
  "id": "sevt_01def...",
  "workflow_run_id": "wrun_01J8XkN5uT3vHpLqRfWdY2",
  "workflow_run_phase_id": "wrph_01Kd3a1f3",
  "processed_at": "2026-10-09T14:01:46Z"
}
```

That value is an `id` in the `phases` array of the run's `workflow_run.created` event, but the API doesn't guarantee it. Looking the name up there is the right approach, since the phase event has no name of its own. Your code should also handle a lookup that misses, for instance by displaying the raw `wrph_` ID.